Meera runs operations for a small catering company and asks Claude to write a staffing plan for the holiday season. She expects the plan to be long, and she wants to keep talking with Claude while she reads it. Her question is where the document will appear.

A draft that Claude writes in chat or in Cowork opens in a side panel next to the conversation. Reports, plans and briefs are examples of such drafts. Anthropic's changelog lists this under Artifacts, a feature of the Claude product.

For Meera, the conversation stays on one side and the staffing plan sits beside it. With the plan open there, she can mark a part she wants changed, type the change, and Claude edits that spot.